An architect at a games studio, Oluwaseun, already has a Google Cloud bucket spread across a multi-region location and would like to reuse it as the place where Anthropic writes inference data from his workspaces. He asks whether he can simply enter that location in his Terraform configuration.

He can't. In the Anthropic Terraform provider, the `anthropic_beta_external_storage` resource takes the bucket's Google Cloud region in `provider_config.gcp.region`, and the value must be one of the single regions that the setup guide lists. Dual-regions and multi-regions aren't supported. `us-east5` is an example of the expected form:

```terraform
gcp = {
  region = "us-east5"
}
```

Oluwaseun needs a bucket in a listed single region. Because creating the resource also activates the storage, which is when Anthropic checks the bucket, he should set up that bucket and Anthropic's access to it before applying.